**Q: Claude Tag says we've hit the limit of 5 gateways, but we only connected four. What's the fifth?**

If you've connected an authorization server, it accounts for a slot. In Claude Tag's **Federated agent access**, an organization can register at most 5 addresses. An authorization server's audience address, which is its **Issuer URL** value or its token endpoint, is also registered as a gateway and counts toward the same 5. You can spot it in the **Gateways** table, where it is marked "Used by a connected authorization server. Manage it from the Authorization servers section." The **Connect an authorization server** dialog words the limit accordingly: "…limit of 5 registered gateways, which includes token endpoints."